A retired carpenter wants his agent to order a replacement saw blade online, but he isn't keen on his card number being handed over in the process.

For purchases, Claude Duet, Anthropic's agent that acts for a user, pays with a one-time card from a wallet like Link from Stripe. The card is limited to that merchant and that amount, so the one used for the blade is tied to that shop and that total. The carpenter sees the item and the total, and he approves the purchase in his Link app. When he pays this way, his real card number isn't shared.

Paying is also one of the steps that a "don't ask me again" rule in Claude Duet doesn't cover, however many purchases he has approved before.